# Worked example: a preflight check for Claude Opus 5.6 request bodies

A team with many Messages API call sites can catch several Claude Opus 5.6 400 errors in its own test suite. This Python function inspects a request body held as a dictionary:

```python
def preflight(body):
    problems = []
    if body.get("thinking", {}).get("type") == "disabled":
        problems.append("thinking can't be disabled")
    if body.get("tool_choice", {}).get("type", "auto") not in ("auto", "none"):
        problems.append("tool_choice must be auto or none")
    for name in ("temperature", "top_p", "top_k"):
        if name in body:
            problems.append(f"omit {name}")
    return problems
```

The first check finds bodies written for a model such as Claude Opus 5. Claude Opus 5.6 answers them with an error beginning `"thinking.type.disabled" is not supported for this model.` The repair is the type `"adaptive"` or no `thinking` field, with `output_config={"effort": "low"}` where the goal was saving tokens.

The second check reflects that Claude Opus 5.6 doesn't allow forced tool calls. A call site that needs a tool call asks for it in the prompt. The third flags the three sampling parameters, which must be omitted regardless of the starting model.

The function covers only part of the rules, and these three need review by hand:

- Computer use requests must declare `computer_toolset_20260801`, not an earlier tool version. Code from Claude Opus 5, 4.8, 4.7, 4.6, 4.5, 4.1 or Claude Sonnet 5 also needs agent loop changes.
- The advisor tool (beta) rejects Sonnet models, Haiku models and Opus models before Claude Opus 5.
- A `fallbacks` list (beta) may name only permitted fallback models.